# Worked example: one engineer, two internal sites, Claude Desktop 3P 20.12914.0

Priya uses the built-in browser in Claude Desktop on third-party (3P), version 20.12914.0. Her organization hasn't set `mcpPersistentAlwaysAllowEnabled` or `autoModeEnabled` to `false`. By default, Claude asks before each action on a private-network site.

**An ordinary task.** Priya adds `tracker.lan` under **Allowed sites** in **Settings > Desktop app** (**Settings > Code** also works). The questions stop for that site in Code sessions and in tasks that aren't threads of a project with a project chat.

**A project thread.** In a thread of a project with a project chat, Claude asks again. She picks **Allow for this session**, available from 20.12914.0 for private IPv4 addresses, single-label names, and names ending in `.local`, `.lan`, `.intranet`, or `.home.arpa`. Claude keeps using `tracker.lan` in that thread, even after she leaves her desk, for up to 24 hours or until the app quits. It still asks before running a script it wrote there and on pages that embed another site.

**A Code session on her device.** `staging.example.com` looks public but leads only to private addresses, so the question offers **Always allow**, also available from 20.12914.0. She confirms in a second window. Claude then reads, clicks, and types there in Code sessions without asking, and runs scripts there in **Auto mode**. Setting either key to `false` would remove the option and void her earlier choice. Organizations managed from the Enterprise Admin Console might not have it.

**A scheduled task.** None of these choices applies in its runs. Only the exception for a Code session in bypass permissions mode does, and only once she uses **Run now**, messages the run, or answers one of its prompts.